**Where do I set the role on a user message in Anthropic's C# SDK?**

*I came from the JSON examples and was about to type `role = "user"` somewhere in my .NET code.*

The basic call has no role to type: you create a `UserMessageParam` and fill in its `Content`. Add the NuGet package with `dotnet add package Anthropic`, then bring in the `Anthropic` and `Anthropic.Models.Messages` namespaces. The client class is `AnthropicClient`, and `client.Messages.Create` is awaited. Its argument is a `new() { ... }` initializer with three properties, `Model`, `MaxTokens` and `Messages`. This request goes to Claude Opus 5.6:

```csharp
using Anthropic;
using Anthropic.Models.Messages;

var client = new AnthropicClient();
var message = await client.Messages.Create(new()
{
    Model = Model.ClaudeOpus5_6,
    MaxTokens = 1024,
    Messages = [new UserMessageParam { Content = "Hello, Claude" }]
});
Console.WriteLine(message);
```